After years of review bots that buried real defects under opinions, a senior engineer wants to know what bar an automated reviewer sets before it speaks. The `/code-review` command in Anthropic's code-review plugin (anthropics/claude-plugins-official) tells its agents: "CRITICAL: We only want HIGH SIGNAL issues."

Three kinds of issue qualify. The first is code that will fail to compile or parse, through syntax errors, type errors, missing imports or unresolved references. The second is code that will definitely produce wrong results regardless of inputs. The third is a clear, unambiguous violation of a CLAUDE.md guideline file where the exact rule can be quoted.

Agents are told not to flag code style or quality concerns, potential issues that depend on specific inputs or state, or subjective suggestions. An issue they are not certain is real should also go unflagged. The command's stated reason is that "False positives erode trust and waste reviewer time."